**Questions and answers about trying Simple Chat App**

*What is Simple Chat App?*
It is a minimal chat application demonstrating the Claude Agent SDK, kept in the `simple-chatapp` directory of the GitHub repository anthropics/claude-agent-sdk-demos.

*What does it take to start it?*
Three commands do the job: `cd simple-chatapp`, then `npm install`, then `npm run dev`. The last one launches the Vite dev server on http://localhost:5173 together with the backend server on http://localhost:3001. The app is opened at the 5173 address.

*Which tools can the agent use?*
It has access to Bash, Read, Write, Edit, Glob, Grep, WebSearch and WebFetch, which makes eight tools in all.

*How does the client learn that a tool is in use?*
The server sends a WebSocket message of the form `{ type: "tool_use", toolName: string, toolInput: {...} }`, which includes the tool's name and its input.

*What signals completion or an error?*
A completed query is reported as `{ type: "result", success: boolean }`. When an error occurs, the server sends `{ type: "error", error: string }`.

*Do chats survive a server restart?*
They do not. Storage is in memory, so restarting the server loses the data.

*Is access to chats restricted?*
The README states that currently anyone can access any chat, and it lists user authentication and authorization among the things to consider for production use.